**Our Vertex AI Office agent spans have no cache token fields. I figured we forgot to switch prompt caching on in the add-in. Where's the setting?**

You didn't miss anything: the Office agent add-in requests prompt caching unconditionally. The `cache_read_tokens` and `cache_creation_tokens` attributes on the `agent.stream` span are copied from the provider's API response, and they're omitted when that response doesn't contain them. Prompt caching is available for Claude Platform. When Anthropic documented this behavior, Amazon Bedrock and Google Vertex AI did not yet return these fields through the client the add-in uses. Once your provider supports them, the two attributes will start showing up in your custom OpenTelemetry collector automatically.